A job that sends the same JSON schema to Claude Sonnet 4.6 every few hours keeps its compiled grammar cached, since every run falls within 24 hours of the previous one. A job that runs once a week leaves a gap longer than that window. The difference comes from the automatic caching in Claude API structured outputs, which holds each grammar for 24 hours from last use. The rule covers Claude Mythos Preview and models with a version of 5.5 or lower.